**Am I right that in a Zoom Rivet app the webhook listeners should be registered before the server is started?**

Yes. The Rivet SDK preflight runbook in the partner-built Zoom plugin, found in Anthropic's `anthropics/knowledge-work-plugins` repository, places listener registration ahead of server start. Its lifecycle order for a `@zoom/rivet` app has five steps:

1. Instantiate the module clients with their auth/receiver options.
2. Register webhook listeners before traffic.
3. Start the client servers and note each module's port.
4. Expose `/zoom/events` for each active receiver endpoint.
5. Make API calls through `client.endpoints.*`.

Registering listeners is step two, starting the servers is step three, and API calls come last.